**Two 200 responses that decline, and only one that falls back**

Status 200 on the Claude API can accompany two different declines. Ordinary text in which Claude turns the request down starts no fallback to another model. A `stop_reason` of `"refusal"` shows that a safety classifier declined, and this is the single kind that triggers fallback, although server-side fallback skips it when the category is an excluded one. Error statuses never trigger fallback: 400 comes from input or copyright validation, while 429, 529, or 500 signals a rate limit, overload, or server error.